**RemoveACollaborator and ModifyCollaboratorRole**

`RemoveACollaborator` and `ModifyCollaboratorRole` are Zoom Docs API operations that act on one collaborator of one file. They share a path with two parameters, `fileId` for the file and `collaboratorId` for the collaborator. `RemoveACollaborator` uses DELETE to remove the collaborator from the file, and `ModifyCollaboratorRole` uses PATCH to modify the collaborator's role on it. The Zoom plugin's reference in Anthropic's knowledge-work-plugins repository lists both under the Collaborator tag:

```
DELETE /docs/files/{fileId}/collaborators/{collaboratorId}   RemoveACollaborator
PATCH  /docs/files/{fileId}/collaborators/{collaboratorId}   ModifyCollaboratorRole
```